**A stop-and-start writing session with Claude: caching both the chat and the system prompt**

A novelist works with Claude in bursts, sometimes going quiet for ten minutes. Two things need handling: the growing chat should be cached turn by turn, and the long system message should return to the cache after eviction, which can follow more than 5 minutes without use. A marker that shifts to the final block of each newest message handles the first. A permanent marker on the system message handles the second, so the following request re-caches it. These are the two `cache_control` markers of explicit multi-turn prompt caching in the Messages API.

```python
system = [
    {"type": "text", "text": "Style guide...", "cache_control": {"type": "ephemeral"}}
]
latest_message = {
    "role": "user",
    "content": [
        {"type": "text", "text": "Revise chapter two.", "cache_control": {"type": "ephemeral"}}
    ],
}
```